An IT administrator at an architecture firm keeps a spreadsheet of the firm's Claude organizations and their IDs. He also keeps finding that staff have signed up for personal Claude accounts with their work email addresses.

Both problems are handled on the Organizations page of Claude centralized management, a beta on Enterprise plans with a console at admin.claude.com. The page shows every child organization, meaning each individual Claude organization under the company's parent organization, in one place with its type and ID, which covers what his spreadsheet tracked. In the Security section of the same page, Restrict organization creation blocks new organizations on the company's verified domains, and that includes personal accounts. He needs to be a parent organization owner or admin to use the page, since child organization admins can't see or change parent-level settings.